You can't read a stored secret back out of a Claude Tag Bundle through the Claude Tag API, because none of its responses include one. After creating a `bearer` credential you see the header's name alone:

```json
"auth": {
  "type": "bearer",
  "headers": [{ "name": "Authorization" }]
}
```

The object around it has the type `bundle_credential`. When freshly created, it shows `read_only` as `false` and `last_used_at` as `null`, along with its `bundle_id` and the `created_at` and `updated_at` timestamps. The API is in beta for Claude Enterprise organizations only.